**The demo `getUser` in the Chat SDK × Managed Agents quickstart**

`getUser`, the function in `src/bot.ts` that supplies a caller's identity, trusts everyone in its demo form. On an unprotected deployed URL, anyone can therefore run research on the owner's bill and read every transcript. The quickstart advises gating the deploy before it exists by turning on the hosting platform's access protection first. That protection is to be treated as a stopgap, lasting until `getUser` performs real authentication.